Sofia's analytics team has been given its own area in the company's Anthropic organization. As the cloud administrator, she wants to attach it to an existing workload sign-in rule and then check what that rule is attached to.

The Claude API handles this with two beta endpoints on a federation rule's workspaces. They share a path and differ by method:

```
POST /v1/organizations/federation_rules/{federation_rule_id}/workspaces
GET  /v1/organizations/federation_rules/{federation_rule_id}/workspaces
```

The first is Add Federation Rule Workspace, which Sofia uses to add the team's workspace to the rule. The second is List Federation Rule Workspaces, which shows the rule's workspaces afterward. In both, `{federation_rule_id}` is the ID of the rule she is working on.

Adding and listing each require an OAuth access token with the `org:admin` scope, from `ant auth login --scope org:admin` or a workload identity federation rule. Admin API keys are not accepted.